**I'm new to Anthropic's Terraform provider. When I read a vault credential, what kinds of authentication can show up under `auth`?**

The `auth` attribute of the `anthropic_beta_vault_credential` data source holds the credential's authentication configuration, and it is read-only. It contains three nested attributes: `environment_variable`, `mcp_oauth` and `static_bearer`.

Each has its own fields. `environment_variable` describes a named environment variable along with where and on which hosts its secret value is substituted. `mcp_oauth` describes an OAuth credential for an MCP server, including token expiry and refresh configuration. `static_bearer` exposes only the URL of the MCP server that the credential authenticates against. The Anthropic Terraform provider is in public beta, so breaking changes are possible.